To stop the layout from jumping, the front-end developer of a fitness-coaching app reserves a message card on a fixed timer after each user question. Sometimes the card sits empty for a while, and she has no identifier to tie it to the reply that eventually fills it.

Claude Managed Agents offers an exact signal through event deltas (beta, header `managed-agents-2026-04-01`). After a connection opts in with `event_deltas[]`, the stream emits an `event_start` when a previewed event starts. It carries the upcoming event's type and `id`:

```json
{
  "type": "event_start",
  "event": {
    "type": "agent.message",
    "id": "sevt_01abc..."
  }
}
```

She can drop the timer, create the card when `event.type` is `agent.message`, and key it by `event.id`. The buffered `agent.message` later arrives with that same `id`.